**Should the newest assistant reply be included in what I compact?**

*I have request N's `messages` plus the reply it produced. Which goes in?*

Use request N's `messages` alone. On-demand compaction on the Claude API (beta `compact-2026-09-04`) takes exactly the `messages` of a request that was already sent, so the reply to that request becomes part of the kept turns, the messages that stay verbatim after the summary. The rule secures two conditions. First, the kept turns must directly follow the summarized messages. Second, the first kept message must not be one the API would merge into the last summarized message, which happens when it has the same role or is a `role: "system"` message. Storing each outgoing `messages` array gives you valid inputs to pick from.